**Can you walk me through the overall order of calls to get from nothing to a joined session with the Zoom Video SDK for Windows in C++?**

The quick start in the Zoom plugin's `video-sdk/windows` skill (Anthropic's knowledge-work-plugins repository) uses five steps. First, `CreateZoomVideoSDKObj()` gives you an `IZoomVideoSDK*`. Second, you initialize it. Third, you register your delegate, the event listener, with `addListener`. Fourth, `joinSession` returns an `IZoomVideoSDKSession*`.

```cpp
IZoomVideoSDK* video_sdk_obj = CreateZoomVideoSDKObj();
ZoomVideoSDKErrors err = video_sdk_obj->initialize(init_params);
video_sdk_obj->addListener(myDelegate);
IZoomVideoSDKSession* session = video_sdk_obj->joinSession(session_context);
```

Here `init_params` is a filled-in `ZoomVideoSDKInitParams` and `session_context` is a filled-in `ZoomVideoSDKSessionContext`. The fifth step is running a Windows message pump, which the skill calls critical for callbacks to work.